**Which kinds of files can Claude actually read out of OneDrive or SharePoint? Half our archive is old .doc and .xls stuff.**

Your older files are covered. Through the Microsoft 365 connector, Claude opens Word, Excel, and PowerPoint files, and that includes the older .doc, .xls, and .ppt formats. PDFs are readable too. So are these plain-text types: .txt, .md, .csv, .tsv, .json, .xml, .html, .htm, and .log.

Claude can't read any format outside that list, even though such files still turn up in search results. Reading from SharePoint takes a work or school account; with a personal Microsoft account, Claude reads from your own OneDrive, including shared items you've added to it.